**Side by side: the two key-based credential types in Claude Tag**

Of the four credential types that the Claude Tag API can add to a Bundle, two take a key as their secret: `gcp_service_account_key` and `oauth2_jwt_bearer`. The API is in beta and limited to Claude Enterprise organizations.

| | `gcp_service_account_key` | `oauth2_jwt_bearer` |
| --- | --- | --- |
| Secret field in `auth` | `key` | `private_key` |
| Maximum secret size | 65,536 bytes | 65,536 bytes |
| Sending `auth` in an update | Changes only the fields sent | Changes only the fields sent |

**What they share.** Both secrets get 65,536 bytes, and no other credential field has a larger byte limit. A key that goes over it causes a `400` response without an error code.

**What the JWT type adds.** With `oauth2_jwt_bearer`, Claude Tag signs a JSON Web Token (JWT) and exchanges it for an access token, so the credential also describes the token and the exchange:

- `token_endpoint`, the HTTPS URL for the exchange, holds up to 4,096 bytes.
- `issuer`, `audience`, `subject` and `scope`, which become the `iss`, `aud`, `sub` and `scope` claims, hold up to 4,096 bytes each.
- `jwt_lifetime_seconds` is an integer from 1 to 3,600, with a default of 300. A value of 0 or 7,200 is out of range.

A violation of any of these also returns `400` with no error code, so check every field rather than assuming that the key was the problem.

**Claims beyond these.** The API has no setting for extra JWT claims. A credential that carries them is read-only to the API, and people change it in claude.ai.